**The Claude buttons page**

Claude buttons is the documentation page that supplies the HTML and CSS for the Claude sign-in button. A developer adding Claude as a sign-in option to a remote MCP connector with a Verified listing, a beta feature, copies the markup and styles for the light or dark button from there and places them on the connector's authorization server. The same page also provides the button colors and the Claude logo file.